**One of my tools returns huge log dumps. Will those eat up the context if Claude calls the tool from code?**

They won't. With programmatic tool calling on the Claude API, the dump goes to Claude's script in the code execution container. The script can filter it, aggregate it, or write it to a file, and only the final output of the execution enters the context window. A script might scan the whole log and output just the error lines, for example. Tool results from programmatic calls also don't count toward your input or output token usage; the final code execution result and Claude's response do. You need the code execution tool at `code_execution_20260120` or later and a supported model, such as Claude Sonnet 5.6.